Machine fault codes on a factory dashboard get turned into short plain-language labels. The prototype used Claude Opus 4.7 with instant, unreasoned answers, and production will run on Microsoft Foundry (hosted on Azure).

The team needs a different model for that platform. On Microsoft Foundry (hosted on Azure), the Messages API can turn off thinking, Claude's reasoning before it answers, for six models. Claude Opus 4.8, Claude Sonnet 5 and Claude Haiku 4.5 make up the first group. Claude Opus 5 and Claude Haiku 5.5 take `thinking.type` set to `disabled`, and Claude Sonnet 5.5 takes `between_tools`; these three are limited to `high` effort or lower.

Claude Opus 4.7 is absent from the Azure-hosted list, although it is listed for Microsoft Foundry (hosted on Anthropic), which has its own, longer set of models.